**`time.monotonic()` and the deadline for a second refresh request**

`time.monotonic()` measures how long ago the first request started when Anthropic's Python sample for Claude Platform Linked billing (beta OAuth) decides whether to repeat a lost refresh. The same request goes out again only within `SECOND_REQUEST_DEADLINE_SECONDS = 4`, a value that must stay below the 10-second read timeout so a timed-out request is never resent. A missed deadline, a transport error, or any status besides `200` on the second request keeps the hold and raises `RefreshOnHoldError`.

```python
started = time.monotonic()
# ... first request ...
if lost:
    if time.monotonic() - started > SECOND_REQUEST_DEADLINE_SECONDS:
        raise hold_error(connection_id, "A refresh got no usable answer.")
```

`hold_error()` creates that exception.